Users of a music-production assistant start by asking for a tempo change and, twenty messages later, want to export stems or look up a sample. The developer wants each conversation to open with a small tool list, grow when a request calls for it, and keep reusing the cached start of the prompt throughout.

The Claude API supports this with prompt caching, `defer_loading` and tool search. Keep a small set of always-loaded tools and cache them with a `cache_control` marker of `{"type": "ephemeral"}`. Use `defer_loading` for the rest, which keeps those tools out of the system-prompt prefix. The model then discovers additional tools through tool search as it needs them.

A discovered definition is appended to the conversation history as a `tool_reference` block and leaves the prefix unchanged. The assistant keeps the same cache hit across every turn, however many tools get discovered along the way.